A ticket lands on the desk of a developer at a ferry timetable app: turn on the asynchronous option for the agent's tools. He scrolls through the code that defines the agent, looking for a true-or-false switch to flip.

The setting is found on the session. In the Go SDK for Claude Managed Agents, async tools are turned on at session creation, through the `AsyncTools` field of `anthropic.BetaSessionNewParams`. The field takes a union, `anthropic.BetaManagedAgentsSessionAsyncToolsParamsUnion`, and setting its `OfEnabled` variant to an empty struct enables them:

```go
session, err := client.Beta.Sessions.New(ctx, anthropic.BetaSessionNewParams{
    Agent:         anthropic.BetaSessionNewParamsAgentUnion{OfString: anthropic.String(agent.ID)},
    EnvironmentID: environment.ID,
    AsyncTools: anthropic.BetaManagedAgentsSessionAsyncToolsParamsUnion{
        OfEnabled: &anthropic.BetaManagedAgentsSessionAsyncToolsEnabledParams{},
    },
})
if err != nil {
    panic(err)
}
```

He closes the agent definition and edits the function that calls `client.Beta.Sessions.New`.